A bare `openssl req -x509` line copied from an old wiki is all that a vineyard's developer has for making a signing authority. He is linking Claude to private harvest-planning tools and wants to know which options the authority should carry.

MCP tunnels on Claude Platform (research preview, access by request) have a proxy whose certificate is signed by a certificate authority (CA) the developer controls. The MCP tunnels quickstart creates that CA with OpenSSL 1.1.1 or later, shown here for macOS or Linux:

```bash
openssl req -x509 -newkey rsa:2048 -nodes \
  -keyout data/ca.key -out data/ca.crt \
  -days 3650 -subj "/CN=mcp-tunnel-ca" \
  -addext "basicConstraints=critical,CA:TRUE" \
  -addext "keyUsage=critical,keyCertSign,cRLSign" \
  -addext "subjectKeyIdentifier=hash"
```

The key is RSA 2048, the validity is 3650 days, and three extensions are added through `-addext`. In Windows PowerShell the arguments are identical, with backticks continuing the lines.